**Scoring a RAG system's final answers as true or false**

To measure whether a Retrieval Augmented Generation (RAG) system answers questions correctly, the Claude Cookbook RAG guide of July 2, 2024 hands a judge model two texts: the answer the pipeline generated and the known Correct Answer. The verdict has two parts, written reasoning inside `<explanation>` tags and then a true or false value inside `<is_correct>` tags. Progress lines show accuracy so far:

```
Processed 70/100 questions. Current Accuracy: 0.7571
```

The guide calls this procedure end-to-end evaluation. Its recorded run used Claude 3 Haiku to generate answers and Claude 3.5 Sonnet to judge them.